Gardeners ask a plant care app things like "why are my tomato leaves curling?" The app has a large set of tools described in ordinary sentences, and its developer maintains a table mapping keywords to tools that keeps missing cases. He would like Claude to look for tools using plain words.

The BM25 variant of the tool search tool on the Claude API fits, since Claude searches with natural language queries under it. He adds this entry to the `tools` array of his `claude-opus-5-6` request:

```json
{ "type": "tool_search_tool_bm25_20251119", "name": "tool_search_tool_bm25" }
```

Claude's search text arrives in the `query` field of its input and is limited to 500 characters. The other variant, regex, uses a `pattern` field instead. Tools that should load only once found carry `"defer_loading": true`, while the search entry itself must not. BM25 tool search works on Claude 4.5 and later models.